### `session.status_idle` needs a guard

`session.status_idle` reports that a Claude Managed Agents session is idle, but it does not always mean that the turn is over. Its `stop_reason.type` may be `requires_action`, which says that the session is waiting on the client and that streaming must continue. A Python loop with custom tools therefore attaches a guard to the case and breaks only on other stop reasons:

```python
match event.type:
    case "session.status_idle" if event.stop_reason.type != "requires_action":
        break
```